# Design note: conversation state for a TypeScript chat service on the Claude API

**Who holds the history.** Our service does. The Claude Messages API is stateless, and we are not using a message thread, which is the exception to the resend rule. Each call to `client.messages.create` in `@anthropic-ai/sdk` carries the whole conversation so far.

**How it is typed.** We define no message interfaces of our own. Stored turns are `Anthropic.MessageParam`, responses are `Anthropic.Message`, and tool definitions are `Anthropic.Tool`. The SDK's types are used for all API data structures.

```typescript
const messages: Anthropic.MessageParam[] = [
  { role: "user", content: "My name is Alice." },
  { role: "assistant", content: "Hello Alice! Nice to meet you." },
  { role: "user", content: "What's my name?" },
];

const response = await client.messages.create({
  model: "claude-opus-5-6",
  max_tokens: 16000,
  messages,
});
```

**The opening entry.** The chat window shows a welcome line before the visitor types anything. That line cannot be the first element of `messages` as an `assistant` entry, because the array has to begin with a `user` message.

**Back-to-back messages.** Visitors often send several short messages before a reply arrives. We store each one as its own `user` entry. Same-role messages in sequence are allowed, and the API merges them into one turn.

**Growth over time.** Resending everything means the input gets larger as a session continues. For long sessions the plan is compaction, a beta feature that summarizes earlier context on the server automatically once input tokens reach a trigger, 150K by default. Adopting it means moving those calls to `client.beta.messages.create`.